**The `model` field**

`model` is one of the frontmatter fields supported by Claude Code skills in the `skills/<name>/SKILL.md` layout. Its function is to override the model. The example-command skill in Anthropic's example-plugin, in the repository `anthropics/claude-plugins-official`, documents the field in its frontmatter reference and offers "haiku", "sonnet" and "opus" as example values:

```
- **model**: Override the model (e.g., "haiku", "sonnet", "opus")
```